**Shared permission rules in Claude Code worktree sessions**

A Claude Code session running in a worktree applies a shared rule such as `Edit(/src/**)` to the worktree's own `src/` folder. The reason is that the storage location of the rule and its anchor are separate things. Claude Code keeps the file at the repository root, while the leading slash is resolved from the primary working directory of the session. A session started at the repository root shows no difference, because both directories coincide there. This is how rules in local settings, `.claude/settings.local.json`, are anchored.